**So if one regulator's mandatory trigger is hit, privacy-legal triage returns DPIA MANDATORY even when our internal trigger says nothing's needed. Correct?**

Correct. Under the use-case-triage skill in the privacy-legal plugin of Anthropic's claude-for-legal repository, meeting the mandatory assessment trigger of any applicable regime produces the classification DPIA MANDATORY, or the equivalent regime-specific mandate. DPIA stands for data protection impact assessment. A single regime is enough, and the outcome holds regardless of the house trigger, which is your organization's own criteria for when a privacy impact assessment is needed. An unmet internal trigger therefore cannot lower the result once a regime mandates the assessment.